Reviewers of a pull request for a database-migration planner want a summary line, and the author has typed "same quality, lower cost." The new Claude API configuration is cheaper, but its eval scores jump around more between runs than the old setup's did.

A fair verdict covers cost, mean quality and run-to-run stability separately. One measured cost migration on a frontier-hard eval ended with exactly that three-part reading: the cost cut was firm, mean quality was comparable to the baseline within noise, and results were noisier than the baseline. The third part came from the confirm stage, where the identical winning configuration scored 11, 6 and 11 out of 20 on three fresh runs and failed its pre-registered stability clause.

If the planner's own fresh runs show that pattern, the summary should name all three findings, since "same quality" hides the added noise.